To see in OpenTelemetry data what an MCP tool, WebFetch or WebSearch returned during a Claude Code session, set the variable shown here:

```
OTEL_LOG_TOOL_CONTENT=1
```

Claude Code 2.1.283 is the version that began including the outputs of those three tool types under that condition. The span event that carries them is named `tool.output`.